Tier 2 of an eval case-set audit is a close read of a sample. The auditor draws twenty to fifty cases from the Claude API eval's case set and applies per-case checks to them. Sampling is stratified across `tags[0]`, the first tag on each case, if that field exists, and is uniformly random otherwise. A human should also read a handful of raw cases, because a second pair of human eyes catches things that no checklist does.